**Then and now: Claude Code habits that early August 2026 made obsolete**

**Running `/reload-plugins` after every install.** This was always required before Claude Code 2.1.221 (August 4, 2026). That release activated plugins installed from `/plugin` right away when it was safe. It also taught `/plugin install` to refresh an out-of-date marketplace catalog and try again before saying a plugin wasn't found.

**Expecting a fork to edit your files.** Sessions made with `/fork` used to share the original session's checkout. Version 2.1.221 gave each forked session a new worktree, so look there for its changes.

**Reaching for ultraplan.** The feature was removed in 2.1.222 (August 4, 2026).

**Treating `/review` as its own command.** Version 2.1.223 (August 6, 2026) turned it into an alias of `/code-review`, which handles the current diff or a PR through `/code-review <level> <pr#>` and offers `/code-review ultra` for a deep cloud review.

**Typing the effort level every time.** As of 2.1.223, omitting the level reused the last one typed. Entering `/code-review high`, or another level, changes it.

**Letting a session on an unrecognized model ID grow freely.** Auto-compact formerly allowed such a session to pass the assumed context window. Version 2.1.223 held it inside that window, with `CLAUDE_CODE_DISABLE_UNKNOWN_MODEL_WINDOW_ENFORCEMENT=1` as the way to restore the previous behavior.